**How to start a gap analysis with /reg-gap-analysis**

The reg-gap-analysis skill in Anthropic's ai-governance-legal plugin (repository anthropics/claude-for-legal) checks a new AI regulation against a team's existing governance. These steps cover getting it started.

1. **Recognize the occasion.** Use the skill when an AI regulation moves, or when you learn about one you missed. Its listed triggers include pasting regulatory text and saying things like "new reg just dropped", "does [regulation] affect us", "gap analysis for EU AI Act" or "compliance check against [AI law or guidance]".

2. **Supply the regulation.** The argument takes one of three forms: the regulation's name, pasted regulatory text, or an attached document. A call by name looks like this:

```
/ai-governance-legal:reg-gap-analysis "EU AI Act high-risk provisions"
```

3. **Know what gets read.** The skill directs Claude to the plugin's practice profile, the `CLAUDE.md` file that records the team's positions, and to five headings in it:
   - `Regulatory footprint`: rules that already apply.
   - `Use case registry`: the AI actually running, and under what conditions.
   - `AI policy commitments`: public or contractual commitments.
   - `Vendor AI governance`: positions in place with vendors.
   - `Impact assessment house style`: assessment practices that exist.

4. **Expect research before analysis.** Claude is instructed to look into the AI regimes currently operative in the jurisdictions of your footprint before any comparison begins. Each regime is examined for six things: scope, applicability thresholds, risk-tier definitions, substantive obligations, enforcement mechanism, and effective dates. The gap analysis is to rest on what that research finds, and hardcoded reference tables are not to serve as its basis.